A wrongly added brand in QuickDesign's Spy Brands library stays there until someone removes it manually, because `spy remove` has not shipped yet. The add itself is paid, auth-only and not rate limited, and it both queries Meta Ad Library and writes a public-DB row. For these reasons, the QuickDesign skill has Claude ask the user through `AskUserQuestion` before every `quickdesign spy add` and never run it automatically.